A project is what keeps a `/my-voice` writing profile and later corrections attached in Claude Cowork. `/my-voice` is the custom skill that stores how a person writes. Creating the project is recommended in both setups: when Claude reads messages through connectors to the person's tools, and when it reads an exported folder of writing samples.